**What "operator-only authentication" means**

Operator-only authentication names the mode that Linked billing uses until you change it. Linked billing is part of Claude Platform OAuth, a Beta Service. In this mode, your operator service account calls Claude with its own credential, names the user profile of a linked customer, and sets `bill_to: "user_profile"` in `billing_policy`. The request then bills that customer. Any linked customer can be billed this way, and their OAuth access token plays no part, so the mode continues to work after that token has expired.